Three contractors share the work on a municipal parking app: one writes Ruby, one scripts everything with cURL, and one builds the meter gateway in Rust. They want to know whether one source of Claude reference material can serve all of them.

The open-source `claude-api` Agent Skill can, with differences. Ruby is fully covered, along with Python, TypeScript, C#, Go, Java and PHP. For these seven languages the skill documents the Messages API SDK, the tool runner (beta) and Claude Managed Agents (beta), Anthropic's hosted surface for server-managed stateful agents.

The cURL user gets the Messages API and Managed Agents (beta), but no tool runner exists for cURL. Rust is an unsupported language, as are Swift and C++. For those, the skill provides cURL/raw HTTP examples, which the Rust contractor can use as the model for his own requests.